# Worked example: funding three bureaus in Claude for Government

An agency has three bureaus: Research, Operations, and Grants. It creates one Claude for Government organization for each. An organization is a group of users with a shared pool of seats and a shared set of policies, and it has its own spend caps, owners, members, seat assignments, and configuration.

**The requirement.** Grants wants a balance that no other bureau's usage can reduce. Research and Operations are content to spend from a common balance.

**Setting up the accounts.** Credits and seats live in a billing account, and Anthropic sets up one or more of these with the agency. This agency arranges for two, called Account A and Account B here.

**Linking the organizations.** Each organization is linked to exactly one billing account, which may be shared with other organizations or used by one alone.

| Organization | Billing account |
|---|---|
| Research | A (shared) |
| Operations | A (shared) |
| Grants | B (its own) |

Linking Research to both A and B would not be possible, since one organization cannot have two billing accounts.

**Dividing the seats.** Tenant administrators, who manage the agency's overall deployment, split each billing account's seat pool among the organizations that it funds. Suppose Account A's pool holds 300 seats. An administrator might allot 180 to Research and 120 to Operations. Account B funds only Grants.

**Controlling the shared balance.** Research and Operations both draw on Account A's credits. To control how much either one takes, a tenant administrator can set a spend cap for each organization.